The `data-consolidate` skill in Claude for Manufacturing keeps Class 6 (genuine one-sided record) clearly apart from Class 1 (orphan record). An orphan references a key that does not exist on the other side of a join and is a problem. A one-sided record, such as an ERP part that has never been produced, generally is not. The skill's reference warns that conflating the two makes the whole report look like noise.